**Q: I just flipped on "Keep only your organization ID and restrictions on disk." Do I need to ask everyone to restart Claude Desktop?**

A restart isn't needed for the trimming. After you turn on that Enterprise Admin Console switch, a running Claude Desktop app cuts down its on-device configuration copy at its next configuration check, which happens every 10 minutes by default. An app that's closed trims its copy at the next launch that downloads the configuration.

Releases before 2.7032.0 ignore the switch. Also note that a related effect does wait for a relaunch: the app stops sending crash reports to Anthropic only from the first launch after the copy is trimmed.